**hCaptcha hosts for Claude Console and claude.ai sign-in**

`hcaptcha.com` and `*.hcaptcha.com` are hosts to allow on a network that restricts outgoing traffic. Sign-in for Claude Console and claude.ai loads a browser check from hCaptcha, and sign-in can fail if that check is blocked. This is one example of a wider point: both products load resources from other hosts, which Anthropic's inbound IP addresses (the ranges your network connects to) don't cover.